Following the instructions for self-hosted sandboxes, a developer at a genealogy site reaches the step that sets `ANTHROPIC_WORK_SECRET` for her family-tree agent's container. Her production workers serve a self-hosted Claude Managed Agents server, and there that step changes. The work item's secret, which the server accepts for one session only, travels in a file.

One workable order is this. The launching code pipes the secret to the container's standard input. The container writes it to a file readable by its own user alone, before the worker that runs the session's tools starts. `ANTHROPIC_WORK_SECRET_FILE` then names that path. With an example path, and `...` standing for the worker's arguments:

```bash
umask 077
cat > "$HOME/work-secret"
export ANTHROPIC_WORK_SECRET_FILE="$HOME/work-secret"
cma-with-egress cma-with-repositories ant beta:worker run ...
```

`ANTHROPIC_ENVIRONMENT_KEY` stays out of the container.